`client.beta.organization.apps.projectTagKeys` is a beta resource in the Anthropic TypeScript SDK for reading project tag keys. Its `retrieve` method takes a `projectTagKeyID` and a parameters object, calls GET /v1/organizations/apps/project_tag_keys/{project_tag_key_id}, and returns a `BetaProjectTagKey`. Its `list` method takes just the parameters object, calls GET /v1/organizations/apps/project_tag_keys, and returns a `BetaProjectTagKeysPageCursor`. Here `client` stands for an SDK client.

```ts
const key = await client.beta.organization.apps.projectTagKeys.retrieve(
  projectTagKeyID,
  { ...params },
);
const keys = await client.beta.organization.apps.projectTagKeys.list({ ...params });
```